A seventh-grade history teacher photographs her printed lesson, uploads it, and asks Claude for versions at three levels. The image is too blurry to read. The k12-lesson-differentiation skill, in Anthropic's GitHub repository anthropics/k12-teacher-skills, covers this in Step 1, which identifies the source lesson by scenario. Hers is Scenario B, an upload. The skill tells Claude to read the upload first and, if it is unreadable, to say so and ask her to re-share it, never silently fabricating the content.

Other starting points have their own rules. In Scenario A the lesson already appears earlier in the conversation, so Claude uses it directly and does not re-ask. In Scenario B2 the teacher links a URL, which Claude fetches and reads, asking for a paste or upload if the fetch fails. In Scenario C no lesson is present, and Claude asks the subject file's clarifying question before proceeding.